**Q: Which GraphQL call does the tres-recon-gaps skill make to get the gaps, and how many does it pull per request?**

The tres-recon-gaps skill in the TRES Finance plugin for Claude Code uses the TRES Finance `reconciliation` query and fetches up to 200 gaps at a time. It always passes `endDate`, the target date confirmed with the user beforehand. Here is the query with its result fields shortened:

```graphql
query GetReconciliationGaps($limit: Int, $offset: Int, $endDate: Date) {
  reconciliation(limit: $limit, offset: $offset, endDate: $endDate) {
    totalCount
    results {
      id
      gap
    }
  }
}
```

The variables are:

```json
{"limit": 200, "offset": 0, "endDate": "<confirmed-date>"}
```

The placeholder is replaced by the confirmed date in `YYYY-MM-DD` format.